AgentPhone lets users create agents, and each of these agents can have its own phone number, voice, greeting and behavior. This is the "Agents" capability of the AgentPhone connector in the Claude marketplace. The tools associated with it include the following five:

```
create_agent
get_agent
list_agents
delete_agent
list_voices
```